**Does a scheduled deployment in Claude Managed Agents need its own `ant apply` run after the agent exists, so I can paste IDs in?**

No. A deployment is part of setup, and `deployments/<name>.md` goes in the same command:

```sh
ant apply agents/<name>.md environments/<name>.yaml deployments/<name>.md
```

The file names the agent and environment by path; a reused environment is named by its `env_...` ID. Its frontmatter holds `schedule`, `async_tools` and the rest of the create body.

The kickoff, which starts each scheduled session, comes from one of two places. A Markdown body is sent as a `user.message`. For an Outcome kickoff, put `initial_events` in the frontmatter and leave the body empty. Don't use both.